`/schedule` in Claude Cowork sets a skill to run on a schedule. A user types it in the prompt, or opens Scheduled in the Cowork sidebar instead. This example runs the Finance plugin's `/variance-analysis` skill:

```
/schedule Every Monday at 9am, if a new actuals file is in FY26-Close, run /variance-analysis against it and write the draft to that folder.
```

The resulting scheduled task checks the `FY26-Close` folder each Monday and writes the draft commentary there when new actuals are present.